For a travel budgeting app, a developer writes a helper script that installs a currency library on first run and then fetches today's exchange rates from a website. It works on a laptop, and the plan is to bundle it for Claude to run through the Claude API as part of an Agent Skill, a directory of instructions, scripts and reference files.

Both steps conflict with the runtime. On the Claude API, Skills run in the code execution tool's sandboxed container, which has no network access and allows no runtime package installation. The script can neither reach the rates website nor install the library while running.

The design has to change before upload. Reference data can ship as a bundled file inside the Skill, costing no context until Claude reads it, and the script must do its work without downloading or installing anything.